Steady timing for audio sent into a Zoom Video SDK session comes from subtracting processing time from a fixed 20 ms interval instead of always waiting the full amount. A timestamp from `std::chrono::steady_clock::now()` is taken as each chunk begins, and the thread later waits out whatever is left. When nothing is left, the sleep is skipped:

```cpp
auto sleepTime = chunkInterval - elapsed;
if (sleepTime.count() > 0) {
    std::this_thread::sleep_for(sleepTime);
}
```

This logic closes each pass of `SendLoop` in the Zoom plugin's `VirtualMic` example for Windows.